The Harvest plugin for Claude lists four tools for clients, users and the account. The client tools are `create_client` and `list_clients`, the user tool is `list_users`, and the account tool is `get_account_settings`. They sit in the same tool list as the plugin's time, project, expense and invoice tools, and the signed-in person's Harvest role and permissions bound what the plugin sees or changes.